**Q: I can already call the Messages API. Is that all I need to follow the Managed Agents part of the Claude Cookbook's OpenTelemetry tracing notebook?**

Not quite. In the notebook published October 13, 2026, tracing a Managed Agents session requires Managed Agents beta access in addition to your Claude API credentials. The Managed Agents calls use the beta header value `managed-agents-2026-04-01`, which the Python notebook stores like this:

```python
BETAS = ["managed-agents-2026-04-01"]
```

That part also assumes you know the basics of Managed Agents, and running it creates a cloud environment and one short session. The tracing itself was also in beta at that date, so span names and attributes can change between versions.